**Keeping thinking settings the same after a tool call**

When a Claude API conversation continues after tools have run, the Claude Cookbook's Python example for Claude Sonnet 5.5 sends the same configuration it used at the start. Thinking stays adaptive with summarized display, which returns a readable summary of the reasoning. Effort, the control for how hard Claude thinks, stays at `"xhigh"`, and the tool list is passed again. The longer history is the one new input.

```python
response = client.messages.create(
    model="claude-sonnet-5-5",
    max_tokens=16000,
    thinking={"type": "adaptive", "display": "summarized"},
    output_config={"effort": "xhigh"},
    tools=tools,
    messages=full_conversation,
)
```

The repeated arguments are `model`, `max_tokens`, `thinking`, `output_config` and `tools`.